Writing a verification routine, a contractor named Dmitri hesitates over what to measure: the bytes as they crossed the network, possibly compressed, or the file he ends up with.

The Claude API's `BetaEligibilityListFile` object settles it. The object holds the length and hash of the file for one version of an eligibility list, and both describe the file itself, not a compressed transfer. It has two fields:

- `sha256` is a string containing the SHA-256 of the file's bytes, written as 64 lowercase hexadecimal characters.
- `size_bytes` is a number in int32 format giving the file's length in bytes.

Dmitri therefore counts and hashes the bytes of the file itself, writes his hash in lowercase hexadecimal so that it can be compared directly, and checks both results against these fields.